Server tools on Claude Platform, the tools that Anthropic executes on its own infrastructure, need no agent loop. Claude calls the tool on its own and the result arrives inside the same response. The application doesn't switch on `stop_reason` and doesn't push tool results back. With the Anthropic Python SDK and `claude-opus-5`, one call followed by reading the content is enough:

```python
import anthropic

client = anthropic.Anthropic()

response = client.messages.create(
    model="claude-opus-5",
    max_tokens=1024,
    tools=[{"type": "web_search_20260209", "name": "web_search"}],
    messages=[{"role": "user", "content": "What is Anthropic's latest model release?"}],
)

for block in response.content:
    if block.type == "text":
        print(block.text)
```